**I heard a Palo Alto Networks customer got a year of pentesting done in three weeks with Claude. Correct?**

Partly. The speed figure is close, but the result came from Palo Alto Networks' internal testing, not from a customer engagement. In Anthropic's May 21, 2026 article on partners using Claude Opus for cybersecurity, Palo Alto Networks reported completing the equivalent of a year's worth of penetration testing effort in under three weeks. Penetration testing is a form of offensive testing, in which defenders attack their own systems as an adversary would. Anthropic listed the figure among the early results partners reported with Opus, next to numbers from Wiz and Accenture.